**Which platform does `Anthropic()` talk to in a toolset agent?**

*Every browser agent sample I see starts with `client = Anthropic()`. My account is on Claude Platform on AWS. Is there a `tool_runner` argument that picks the platform?*

The client determines the platform. An agent built on the SDK browser or computer toolset with the `Anthropic` client, written `Anthropic()` in Python and `new Anthropic()` in TypeScript, calls the Claude API.

To run on a different supported platform, create that platform's SDK client instead. Each platform's page in Anthropic's docs shows its client. Claude Platform on AWS is supported, as are Amazon Bedrock, Microsoft Foundry, and Claude Models on Google Cloud (Anthropic managed and Google managed). The toolsets are in beta on each of these and on the Claude API.